**Q: Do the market-position templates in ib-check-deck's terminology file all make you name something specific? That's how I remember them.**

Your memory is accurate. The IB Terminology Reference, which sets out wording for investment banking (IB) materials in the ib-check-deck skill of the pitch-agent plugin (GitHub repository anthropics/financial-services), prefers three phrasings for market position:

- "#X player in [specific segment]"
- "Leading provider of [specific offering]"
- "Differentiated positioning through [specific attribute]"

Each one ends in a bracketed slot that asks for a specific segment, offering or attribute. The first template also calls for a rank, written as #X.